Transactional Email & Deliverability - Automations.app, a plugin in the Claude marketplace on claude.com, covers the link between events and the emails they relate to. Its listing says that it maps webhooks and product events to email templates, and that it prevents duplicate sends. Both tasks belong to its stated purpose of building transactional emails for ecommerce, SaaS, and service websites.